Weeks after removing a CloudFormation stack, the bookkeeper at a seasonal ice-rink scheduling app still sees a bucket and an encryption key in the AWS account. The developer had expected everything to disappear.

This is how the Enterprise Frontier Safeguards (EFS) Amazon S3 template on Claude Platform is built. Its KMS key and bucket both carry:

```yaml
DeletionPolicy: RetainExceptOnCreate
UpdateReplacePolicy: Retain
```

Deleting the stack ends Anthropic's access, and "Stop using your bucket" in Anthropic's documentation is read first. The bucket, its policy, its lifecycle rules and the key all stay, and retained data remains until the customer deletes it.

Emptying the bucket takes one more step. The bucket policy statement `NobodyHardDeletesSlabVersions` blocks permanent deletion of versions under `slab/` and `safeguards-data/slab/`, so that statement is removed first.